# Interview-style exercise: publishing an organization's second app

**Setup.** An organization without invoiced billing already proved `example.com` and `example.org` for an earlier product. It's now publishing another app with Linked billing, the Claude Platform OAuth beta feature that lets customers link their organizations for billing. The values are:

```text
Homepage:      https://studio.example.com
Redirect URIs: https://auth.example.com/callback
               https://login.example.org/callback
               http://127.0.0.1:8080/callback
```

**What is the app's domain?** It's `studio.example.com`: the homepage's hostname, less any leading `www.`.

**Would that domain cover the first redirect URI?** No. A proof extends to the domain and its subdomains, and `auth.example.com` is a sibling. A homepage on `example.com` would cover both hosts.

**So is publishing blocked?** It isn't. The organization's earlier proofs still count, because a proven domain stays proven. `example.com` covers the homepage and the first URI, and `example.org` covers the second. With the homepage and all non-local redirect URIs covered, the Claude Console skips **Prove your domain**, and the URIs are free to sit outside the homepage's domain.

**Why doesn't the third URI matter?** It's local. A redirect URI on `127.0.0.1`, `localhost`, or `[::1]` never has to match the homepage's domain. Once the app is live, though, editing that URI sends the app to review, even though the Console runs no domain check on it.

**Suppose a proof were needed and the dialog box gave no record.** If a message appears in place of the TXT record, such as one saying that the organization already has 20 domain names, the process stops there until the matter is resolved. The team should ask Anthropic support for help.